An analyst named Tomás is reconciling AWS activity for his team's Claude usage on Amazon Bedrock. Every developer now has a session named by email, yet one extra session called `claude-apps-gateway` keeps appearing, and he suspects someone's requests are slipping past the per-person naming.

That session is expected. When the Claude apps gateway runs with per-developer AWS cost attribution (`session_name` set in an upstream's `assume_role` block, Claude Code v2.1.281 or later), each developer's model requests are signed with their own session. Two kinds of call are not: token-counting calls, and the one-token request that the gateway sends when it can't count. Both appear in AWS under the session `claude-apps-gateway`.

The same name has a second use. If `session_name` is left unset on an `assume_role` block, every request uses that one session, so Tomás can check each upstream's block in `gateway.yaml` too.